**Sample `refresh` values for Notion's MCP server?**

*Got the access token part working in a Claude Managed Agents vault. Just need to see the renewal part filled in, and where it goes.*

Put `refresh` inside `auth`, alongside `type`, `mcp_server_url`, `access_token` and `expires_at`:

```json
"auth": {
  "type": "mcp_oauth",
  "mcp_server_url": "https://mcp.notion.com/mcp",
  "access_token": "<current access token>",
  "expires_at": "2026-04-02T14:00:00Z",
  "refresh": {
    "refresh_token": "<refresh token>",
    "client_id": "<your OAuth client_id>",
    "token_endpoint": "https://api.notion.com/v1/oauth/token",
    "token_endpoint_auth": { "type": "none" }
  }
}
```

The block has four fields. `refresh_token` and `client_id` are your OAuth values, `token_endpoint` is where Anthropic posts the `refresh_token` grant, and `token_endpoint_auth` says how the client authenticates there. This example uses `"none"`, which fits a public OAuth client with no secret. A confidential client uses `client_secret_basic` or `client_secret_post` and supplies a `client_secret`.